**The Allow self-hosted environments setting**

**Allow self-hosted environments** is an organization setting that an Owner turns on. Until it is on, the API call that creates a Claude Code self-hosted environment, a POST to `https://api.anthropic.com/v1/code/runners/self-hosted/pools`, fails with a `403` `permission_error`. The error reads `self-hosted runners are disabled by your organization's policy`. Self-hosted environments are in public beta on Team and Enterprise plans.